**Which shows more of what a tool call actually did: Compliance API transcripts or OpenTelemetry logs from Cowork and Claude Code?**

Compliance API transcripts, available to Claude Enterprise organizations, carry more tool detail. For local sessions (on users' machines) and remote sessions (in the cloud) alike, a transcript holds user prompts, assistant responses, tool inputs, and tool results. Each tool input and each text entry of a tool result is truncated to 10,000 bytes by default, or up to about 1 MiB on request.

OpenTelemetry logging also includes prompts and responses, subject to its content-capture settings. For tools it gives truncated summaries of inputs and result metadata such as size and success. Claude Code can additionally capture result content through an optional setting, and that capture is size-capped.